A market-research app lets analysts ask an agent to work through survey data. Afterwards the interface should show a panel of the files that belong to that one run, and the developer has been trying to guess filenames from the agent's replies.

Claude Managed Agents, a beta API, can list a session's files directly. In the Ruby SDK this uses the files list call with two arguments: the session ID as `scope_id`, and the `managed-agents-2026-04-01` beta in the `betas` array.

```ruby
files = client.beta.files.list(
  scope_id: "sesn_abc123",
  betas: ["managed-agents-2026-04-01"]
)
```

Here `sesn_abc123` stands for the real session ID. The method lives under `client.beta.files`, and `scope_id` is what scopes the listing to the chosen session. The entries are in `files.data`, and each has an `id`, such as `files.data[0].id`, that can be passed to `client.beta.files.download` when an analyst picks a file.